A privacy counsel at a retailer is tidying her assistant's settings. One regulatory regime on the list no longer seems relevant to her work, and she asks Claude to wipe it out.

The `/privacy-legal:customize` skill, in the privacy-legal plugin of Anthropic's claude-for-legal repository, has a guardrail for this request: "Never delete a section." When a user wants to "remove" a regime from scope, the skill tells Claude to offer to mark it in the practice profile instead, with this label:

```
[Not currently in scope]
```

Claude is also to explain what flagging drops as a result, so she learns which issues would no longer be raised before she confirms. The regime's entry stays in the profile, carrying the label in place of being deleted.